**Setting how hard Claude works in a Slack thread**

A Slack user can decide how much effort Claude puts into a particular thread by including a level in a mention of Claude. Claude Tag gained this per-thread effort control on December 17, 2026, as part of the Claude Code 2.1.352 release. The keyword is `!effort`, written before the level:

```
!effort xhigh
```